**Before running Claude coordinate extraction at scale**

A developer about to send a large set of forms or screenshots through the Claude API for bounding boxes should first look at a sample of the results against the images to confirm the boxes land where they belong. It is equally worth confirming that the prompt spells out how coordinates are to be written. Both steps improve how accurate the coordinates turn out, and both are needed because Claude's spatial reasoning is limited.